**We run most workloads on Google Cloud and a few on AWS. Which of those can host Claude Managed Agents, and is it production GA on any of them?**

Both clouds have an option, and none of the options is generally available. Claude Managed Agents is a beta feature on all four platforms that offer it:

- Claude API (beta)
- Amazon Bedrock (beta)
- Claude Platform on AWS (beta)
- Claude Models on Google Cloud (Anthropic managed) (beta)

On the Google side, the supported offering is the Anthropic-managed one. AWS gives you two routes, Amazon Bedrock and Claude Platform on AWS. The beta header value for the feature is `managed-agents-2026-04-01`.